**A pull request conversation about a Claude Tag configuration file**

The repository holds Slack settings that a job applies with the Claude Tag API (beta, Claude Enterprise only). The pull request adds one channel, deletes two lines and edits one.

**Author:** I added the design team's channel under its display name.

**Reviewer:** Key it by Slack's own IDs, such as `T01ABCD2EFG` for the workspace and `C05HJKL6MNP` for the channel. The job finds each channel by those IDs, and it sets up any that is missing before it compares anything.

**Author:** Done. The deletions are only cleanup.

**Reviewer:** They produce writes. The job compares each returned channel's stored values with this file, sends what differs, and clears what the file doesn't declare. Only the reply mode and an environment that is a restricted runner pool are excepted.

**Author:** The first deleted line set `enabled` to `false` on an old channel.

**Reviewer:** Clearing a stored `false` can turn Claude on there, since the channel goes back to inheriting.

**Author:** The second was a guest policy of `restrict`.

**Reviewer:** That value keeps Claude from answering while a Slack guest is in the channel. With it cleared, Claude can answer while a guest is present. Confirm that you want this.

**Author:** The edit moves another channel to `restrict`. That one is safe, surely?

**Reviewer:** Changing a guest policy can end Claude's running sessions in the channel. List all three changes in the description so that they are checked before the sync.